**Why a memory directory appears and disappears with the session**

Anyone watching `/mnt/memory/` on a self-hosted Claude Managed Agents host sees a store's directory show up as a session starts and vanish once that session is over. The directory is a working copy, downloaded after a work item is claimed for a session with memory stores attached. The credential for that download is the per-session `secret` carried by the work item. All of this is handled by the SDK worker, `EnvironmentWorker` (Python, TypeScript or Go), which refuses the work item if the path is already occupied and performs no removal if it gets killed.